**I only need one Claude Tag workspace. I assume I put its `slws_` id into `slack_workspace_id` on the list call?**

That is the wrong identifier. On the Claude API's beta List Slack Workspaces endpoint, the `slack_workspace_id` query parameter takes Slack's own identifier for the workspace, the value found at `slack.workspace_id` in the workspace object. It does not take the object's `id`. The response keeps its list shape: `data` holds that workspace alone, or it is empty when the workspace is not set up. One exception applies: a workspace of a Slack Enterprise Grid that your organization has connected returns 404 until it is set up.

```bash
curl 'https://api.anthropic.com/v1/organizations/claude_tag/slack_workspaces?slack_workspace_id=T0123ABCD' \
    -H 'anthropic-version: 2026-10-21' \
    -H 'anthropic-beta: experimental-claude-tag-2026-10-21' \
    -H "Authorization: Bearer $ANTHROPIC_API_KEY"
```